Trying out a sample support page, a product designer named Noor notices two things. Both people can draw on the shared page, and two of the input boxes are meant to stay hidden from the helper. She asks which lines control this.

Both behaviors come from the settings object in the customer example of the zoom-cobrowse-sdk skill, part of the partner-built Zoom plugin in anthropics/knowledge-work-plugins. For the Zoom Cobrowse SDK, `allowAgentAnnotation: true` lets the agent draw and `allowCustomerAnnotation: true` lets the customer draw. The `piiMask` setting picks fields by CSS selector, so inputs given the `pii-mask` class are masked from the agent.

```javascript
const settings = {
  allowAgentAnnotation: true,
  allowCustomerAnnotation: true,
  piiMask: {
    maskCssSelectors: ".pii-mask",
    maskType: "custom_input"
  }
};
```

```html
<label>SSN: <input type="text" class="pii-mask" placeholder="XXX-XX-XXXX"></label>
```

The object is passed as the first argument to `ZoomCobrowseSDK.init`.